**I thought prompt caching only ever made things cheaper. Why would my first cached request to Claude Mythos 5.1 cost more than a normal one?**

Storing content in the prompt cache, called a cache write, is billed above the base input rate. On Claude Mythos 5.1, regular input costs $10 per million tokens (MTok), a 5-minute cache write costs $12.50 / MTok, and a 1-hour cache write costs $20 / MTok.

Take a 200,000-token prompt as an example. Sent as ordinary input it costs $2.00, written to the 5-minute cache it costs $2.50, and written to the 1-hour cache it costs $4.00. The savings arrive with later cache reads, priced at $0.25 / MTok on Claude Mythos 5.1. Claude Mythos 5.1 is open only to verified organizations.